**Adding a new organization-owned Plugin through the Claude API**

An organization that wants to add a Plugin of its own through the Claude API starts by uploading the files of the Plugin's first version. That upload creates two things: the organization-owned Plugin and its first version. The request is a `POST` to the organization's plugins path:

```http
POST /v1/organizations/plugins
```

Among the beta endpoints, it goes by the name Create Plugin.